The `api_keys` paths of the Admin API offer two requests that enable an API key in a Claude Console organization. One is a dedicated endpoint:

```
POST /v1/organizations/api_keys/{api_key_id}/enable
```

The other is `POST /v1/organizations/api_keys/{api_key_id}` with `"status": "active"`. Both belong to the people and access group of sensitive actions, the requests that change who has access. By default each needs an access token with the `org:admin` scope, and an API key sent instead gets a 403 with `api_key_sensitive_actions_disabled`.